# Case study: booking a recurring standup with Claude API tool use

A user of an agent built on the Anthropic Python SDK and `claude-opus-5-6` asks for a weekly team standup at 9am on four Mondays starting March 30, 2026, with alice@example.com, bob@example.com and carol@example.com invited. The agent has one tool, `create_calendar_event`, and its `input_schema` (the JSON Schema describing the arguments) is:

```python
{
    "type": "object",
    "properties": {
        "title": {"type": "string"},
        "start": {"type": "string", "format": "date-time"},
        "end": {"type": "string", "format": "date-time"},
        "attendees": {"type": "array", "items": {"type": "string", "format": "email"}},
        "recurrence": {
            "type": "object",
            "properties": {
                "frequency": {"enum": ["daily", "weekly", "monthly"]},
                "count": {"type": "integer", "minimum": 1},
            },
        },
    },
    "required": ["title", "start", "end"],
}
```

Only `title`, `start` and `end` must be present. The optional parts suit this request: three addresses fit `attendees`, and `recurrence` can express a `weekly` frequency with a `count` of 4.

How Claude divides the job is not fixed in advance, so the agent's loop may make a single pass or several. The program doesn't need to know which. Whenever a response contains a `tool_use` block, the program runs the tool and answers with a block that names the call's `id` and carries the output as JSON text:

```python
result = {"event_id": "evt_123", "status": "created", "title": tool_use.input["title"]}
tool_result = {
    "type": "tool_result",
    "tool_use_id": tool_use.id,
    "content": json.dumps(result),
}
```

After the loop exits, the program takes the first block of type `"text"` from the final response and prints its `.text`:

```python
final_text = next(block for block in response.content if block.type == "text")
print(final_text.text)
```

Anthropic's tutorial gives this expected output:

```text
I've set up your weekly team standup for the next 4 Mondays at 9am with Alice, Bob, and Carol invited.
```